To change the tags on a project, an organization's Rust code sends `POST /v1/organizations/apps/projects/{claude_project_id}/tags`. To read them, it sends `GET` to the same path. The result type is `BetaProjectTags` in both cases. The Anthropic Rust SDK provides the write as `update(TagUpdateParams)` and the read as `retrieve(TagRetrieveParams)`, both on the beta resource `client.beta().organization().apps().projects().tags()`.

```rust
// params: TagUpdateParams
client.beta().organization().apps().projects().tags().update(params).await
// returns BetaProjectTags
```